**How many helpers did the lead typically launch in Anthropic's Claude Opus 5.5 team runs?**

Usually none. In the elapsed-time experiments, the lead agent had a tool for starting helpers of the same model, with no cap on their number, yet it seldom called it. In the team configuration without the "Time matters here" sentence and elapsed-seconds clock, a helper was started in:

- 5 of 300 attempts on DRACO (deep research)
- 13 of 1,479 attempts on Humanity's Last Exam
- 0 of 280 attempts on Anthropic's physics problem set

Read the team figures accordingly. They mostly describe one lead agent doing the work alone while carrying the team's own instructions and tools.